To test the cost calculator of a marathon-coaching app, its developer wants known answers for Claude API prompts that mix 1-hour and 5-minute prompt cache breakpoints.

Billing uses three positions: `A`, the token count at the last cache hit; `B`, at the last 1-hour `cache_control` block after `A`; and `C`, at the last `cache_control` block. Reads cover `A`, 1-hour writes `B - A`, and 5-minute writes `C - B`. Three breakpoint sequences make good fixtures:

1. 1h hit, three 1h misses, 5m miss. A cache read ends at the hit (`A`), a 1-hour write ends at the third miss (`B`), and a 5-minute write ends at `C`.
2. Four 1h misses, 5m miss. `A` is 0, so there are only 1-hour and 5-minute writes.
3. 1h miss, then a final 5m hit. `A`, `B` and `C` coincide, and the whole cached prefix is a cache read.